**How to print everything in a Claude Managed Agents memory store (Python SDK)**

Use this procedure to see what an agent has saved about a user. A memory store is the container of text files that an agent reads and writes under `/mnt/memory/{store-name}` during a session. The feature is part of the Claude Managed Agents public beta and may change before general availability. Memory store methods need a recent release of the Python SDK, such as `anthropic>=0.91.0`, which adds the required `anthropic-beta` header for every method under `client.beta`.

1. Take the ID of the store, for example `store.id` from the object returned by `client.beta.memory_stores.create(...)`.
2. Call the list method with `view="full"`. That argument is what puts file content into the response.
3. Loop over `page.data` and keep only entries whose `type` is `"memory"`.
4. Read `path` and `content` from each one.

```python
from anthropic import Anthropic

client = Anthropic()

page = client.beta.memory_stores.memories.list(
    store.id,
    view="full",
)
for memory in page.data:
    if memory.type == "memory":
        print(f"=== {memory.path} ===")
        print(memory.content)
        print()
```

Expect paths without the mount prefix. In the Claude Cookbook memory example of April 24, 2026, the agent wrote `/mnt/memory/shopper-preferences/preferences.md` inside its environment, and this loop printed the header `=== /preferences.md ===` followed by the customer's sizes, style, budget and materials.

The files returned here are not a special agent-only format. Whatever the agent writes to the mount becomes a regular memory document, and your application can edit or delete it through the API as well as read it.